A debate-practice app gives Claude Opus 5.5 a judge's system prompt and Claude Sonnet 5.5 a sparring partner's prompt within one conversation. The handoff to Sonnet 5.5 works, and the return to Opus 5.5 fails with a 400.

This matches behavior observed on 2026-12-16 on the Claude API with per-model system prompts or tool sets. With `prefix_mismatch_behavior` in `"error"` mode, Claude Sonnet 5.5 to Claude Opus 5.5 returned a 400 on the switch. Opus 5.5 to Sonnet 5.5 and back returned a 400 on the return. Both failures were on Sonnet 5.5's `thinking` block, which fails the prefix check (the test that the conversation before a block is unchanged) under Opus 5.5's different prompt. In `"drop_block"` mode only the other model's blocks were dropped.

Send both models the same `system` and `tools`, and append each role's instructions as a `role: "system"` message.